**Built-in browser** is the organization setting that turns the Claude desktop app's browser on or off on Team and Enterprise plans. To change it, sign in to Claude as an Owner or Primary Owner, go to **Organization settings > Capabilities**, find **Built-in browser**, and turn it on or off. On Enterprise plans, users aren't notified automatically when it is turned on, so the organization should let them know through its internal channels.